**The first entry in `networkPolicy.egress.mcpServers`**

`networkPolicy.egress.mcpServers` must include the OAuth authorization server when a Claude Enterprise MCP tunnel routes to it and the Helm chart's egress policy is on. It is a top-level chart value. While the list is empty, a default rule allows all pods in the release's namespace, and the first entry ends that rule. If the authorization server is your first entry, add your other servers alongside it.